Brightdeck, the slides plugin in the Claude marketplace, has four tools that deal with sharing decks and managing permissions. Going by their names, two concern sharing a presentation and getting its share link, while the other two concern listing permissions and revoking one. Its marketplace listing gives them as follows:

```
deck_share_presentation
deck_get_share_link
deck_list_permissions
deck_revoke_permission
```